**Reviewer's checklist for a quote-build cost buildup**

The quote-build skill in Anthropic's Claude for Manufacturing plugin exists, by its own account, to show cost basis. A number with no derivation is one that an estimator will not trust and cannot defend to a customer, whereas a derived number can pass to a manager with no rework. These checks follow the skill's rules.

- [ ] **Every line names its source and its assumption.**
- [ ] **The material price has a date.** The date is always required, because material markets move: a price from eight months ago yields a different quote than last week's. A volatile price is described as volatile, and the quote carries a validity caveat.
- [ ] **Nothing is priced from an outdated routing.** A routing for a superseded revision appears marked as superseded and contributes no hours.
- [ ] **Vendor work shows price, date and lead time.** Heat treat, plating and coating done by a vendor form the outside processing line, and that step is frequently what constrains the promised date, more than the machining.
- [ ] **Gaps in sourced vendor pricing are visible.** A quantity that falls outside every awarded break is named and never interpolated. An MOQ (minimum order quantity) higher than the quote quantity, or a validity that has expired, is flagged on the line. A bid lacking a selection record, the record of the buyer's decision, reads "a supplier quote, not awarded".
- [ ] **Tooling treatment and ownership are stated.** Fixtures or dies are often billed separately as NRE, non-recurring engineering, instead of being amortized. Since the choice changes the comparison entirely, the buildup says which applies and who owns the tooling at the end.